A tabletop-game publisher wants an agent that playtests rule changes by simulation. The developer's whiteboard has three boxes: a versioned definition of the agent, a template for its sandbox, and a run that keeps its state and streams events.

Claude Managed Agents has a Claude API counterpart for each box:

- The Agents API defines reusable, versioned agent configurations (`POST /v1/agents`, `GET /v1/agents`).
- The Environments API configures sandbox templates for agent sessions (`POST /v1/environments`, `GET /v1/environments`).
- The Sessions API runs stateful agent sessions in managed cloud sandboxes (`POST /v1/sessions`, `GET /v1/sessions/{id}/events/stream`).

She defines the playtester as an agent, describes its sandbox as an environment, starts a session for each rule change, and follows that session's event stream by its ID. All three APIs are in beta, and beta features are accessed through beta headers.